Before telling colleagues that the new setup works, an IT administrator named Greg wants visible proof that Claude Code is really checking their Python code. The install reported `Plugin is now active.`, but he has seen nothing since.

A deliberate mistake is the way to test a code intelligence plugin such as `pyright-lsp`. In a terminal session, Greg asks Claude to introduce a type error in a Python file and then fix it. That edit launches the language server, the program that reports errors to Claude. He then looks under the edit that introduced the error for a line in this form:

```
Found N new diagnostic issues in M files (ctrl+o to expand)
```

That line means the language server started. If it doesn't appear, he runs `/plugin` and opens the **Errors** tab.